An associate finds two serious problems in a deck: one revenue figure differs between two slides, and a headline claims growth that the chart behind it doesn't show. She needs to record both so that a colleague can find and fix them.

The Deck Check Report template of the ib-check-deck skill, in the Pitch Agent plugin of Anthropic's anthropics/financial-services repository, has a Critical Issues section with a subsection for each kind:

```markdown
### Number Consistency
1. **[Issue name]** (Slides X, Y)
   - Slide X: [value]
   - Slide Y: [value]
   - Action: [recommendation]

### Data-Narrative Alignment
1. **[Issue name]** (Slides X, Y)
   - Claim: "[quoted text]"
   - Data shows: [contradiction]
   - Action: [recommendation]
```

The revenue mismatch goes under Number Consistency, which lists the value on each slide. The headline goes under Data-Narrative Alignment, which quotes the claim and states the contradiction that the data shows. Both entries name the slides and end with a recommended action.